**Q: I'm an Owner in our Claude Enterprise organization. On Data and privacy there's a row ending in "HIPAA configuration" with an Apply button next to it. Can I click it and roll back later if something breaks?**

Neither part of that plan works. On **Organization settings > Data and privacy**, a row below **HIPAA configuration** whose title ends in "HIPAA configuration" and carries an **Apply** button means the unified HIPAA configuration, which covers Claude Code, isn't applied yet. Only the Primary Owner can apply it, and once applied it can't be undone. Applying it also ends Zero Data Retention for Claude Code permanently, if your organization has that. Should the Primary Owner find the button grayed out, hovering over it shows the reason.